Combining alternatives with `anyOf`, `oneOf`, `allOf` or `not`, branching with `if`/`then`/`else`, and reusing definitions through `$ref` and `$defs` are all permitted when describing a Model Context Protocol (MCP) tool's arguments, as is every other valid JSON Schema 2020-12 keyword. The condition is that `type: "object"` stays in place. These keywords go in the tool's `inputSchema`, and the change comes from SEP-2106, a proposal created on 2026-01-06 with Final status. It stands as a historical record, while authoritative requirements live in the current MCP specification and changelog.